**Q: Need scopes for two Zoom calls: who didn't show up to a webinar, and earlier runs of a webinar.**

For the no-shows, the endpoint is Get webinar absentees, and its granular OAuth scope is `webinar:read:list_absentees`. For earlier runs, the endpoint is List past webinar instances, which uses `webinar:read:list_past_instances`. These pairings come from `granular-scopes.md`, the OAuth reference in the Zoom plugin in Anthropic's knowledge-work-plugins repository.

Both scopes are listed in three forms. The absentee endpoint also accepts the listed variants `webinar:read:list_absentees:admin` and `webinar:read:list_absentees:master`, and the past-instances endpoint has `webinar:read:list_past_instances:admin` and `webinar:read:list_past_instances:master`.